**My understanding is that the doca-argus skill deals with a security container that sits on the BlueField but also keeps an eye on the host. Is that right?**

That is right. In the NVIDIA DOCA plugin on the Claude marketplace, the `doca-argus` skill is for deploying or operating the DOCA Argus Service. The plugin's listing describes that service as the packaged BlueField-side runtime-security container, and says that it watches both the BlueField and the attached host for suspicious activity. The watching is done by the Argus Service itself; the skill applies when someone is deploying that service or operating it. It is separate from the similarly named `doca-argp` skill in the same plugin, which handles DOCA Arg Parser CLI work.